**MCP client: definition**

An MCP client is the component that lets an application communicate with a Model Context Protocol (MCP) server and access the functionality that the server provides. It sits between the application's logic and the server as a bridge. Application code, such as a program that sends questions to Claude through the Claude API, makes simple method calls on the client and does not need to deal with the underlying connection details.